**Q: We run several instances of our MCP server behind a load balancer. If a tool has to ask the user something halfway through, I assume we need a shared store or some way to pin the client to one instance. Is that right?**

Not with the 2026-07-28 Model Context Protocol specification. Its Multi Round-Trip Requests (MRTR) pattern is a standardized way for a server to request additional information while processing a client request, and it requires neither a shared storage layer across server instances nor stateful load balancing.

The server responds that it needs more input, and the client later retries the original request with that input. Any context the server needs can be encoded in the `requestState` field, which the client echoes back. The instance handling the retry needs nothing beyond what is in the retry request itself.